For a real-estate listing tool, the plan was to hand Claude a web link to each property photo and floor-plan document. The fallback was to upload each file once and refer to it afterward. The tool calls Claude through Amazon Bedrock's `bedrock-runtime` endpoint.

Neither plan works there. The first depends on URL sources for images and documents, and the second depends on the Files API. Both input sources are unsupported on `bedrock-runtime`. PDF support itself is available, through both the Converse API and the InvokeModel API, but a URL or a Files API reference cannot be how the document is supplied.

If the developer needs those input sources, each feature's Availability section shows where it is offered. Claude Platform on AWS is an Anthropic-operated alternative with AWS Marketplace billing and typically same-day feature access.